Claude Code can refuse the call that resumes a stopped security scan, and Claude then ignores the refusal's suggestions. It waits, stopping nothing, if the run is still going, and asks the user to type the command again in a minute if the run has not exited. A missing run journal means only the original session can continue the scan. A block by the user, the permission mode or the classifier leaves the scan continuable once allowed, with nothing removed. Other refusals end as "No way on", where Claude explains why the scan cannot go on. The Claude Security plugin's `continue-scan.md` lists these cases.